At a marketing firm, Hannah tracks requests for higher Anthropic spending caps in a shared notes file that is always out of date. She asks a colleague to build a small Rust service that reads the requests directly.

The Anthropic Rust SDK exposes spend limit increase requests through the beta resource `client.beta().organization().spend_limits().increase_requests()`. Two of its methods read data. `list(IncreaseRequestListParams)` sends `GET /v1/organizations/spend_limit_increase_requests` and returns `Page<BetaSpendLimitIncreaseRequest>`. `retrieve(IncreaseRequestRetrieveParams)` fetches one request with `GET /v1/organizations/spend_limit_increase_requests/{spend_limit_increase_request_id}` and returns `BetaSpendLimitIncreaseRequest`.

```rust
// params: IncreaseRequestListParams
client.beta().organization().spend_limits().increase_requests().list(params).await
```

Anyone matching logs against code should note that the Rust call is nested under `spend_limits()`, while the URL uses the separate path segment `spend_limit_increase_requests`.